An investor relations manager has last quarter's earnings presentation, forty slides that her team polished for weeks, and a fresh set of results. She wants the figures changed and everything else kept as it is.

The deck-refresh skill is written for this job. It belongs to the pitch-agent plugin in Anthropic's anthropics/financial-services repository on GitHub, and it updates an existing presentation with new numbers without rebuilding it. Its description names quarterly refreshes, earnings updates, comp rolls and rebased market data as typical uses.

She can ask in ordinary words. The skill is meant to apply to requests such as "update the deck with Q4 numbers", "refresh the comps", "roll this forward", "swap in the new earnings" or "change all the $485M to $512M". Under the skill, the deck remains the authority on formatting, and Claude changes only values.